A sales manager at a small medical supplies distributor in Santiago wants to sell to Chilean public hospitals. She already works in Claude and would like to look through government tenders, read their requirements and check prices without switching tools all day.

Masnet, a plugin listed in the Claude marketplace, is built for working with Chile's public procurement from Claude. Its listing says it lets a user search and evaluate licitaciones, the tenders published on Mercado Público. It can cite the bases, which are the tender documents, and put questions to KIM, Masnet's document assistant. It also covers market prices and purchase orders. She would add it from its listing with the "Add to Claude" button and then ask about tenders, documents, prices or orders in a conversation.